**Q: My understanding is that once I configure a `SessionStore` in the Claude Agent SDK, transcripts go to Postgres instead of local disk, and a database outage would crash the run. Right?**

Both parts are mistaken. `SessionStore` is an adapter that mirrors session transcripts to shared storage such as S3, Postgres or Redis, and it does not replace local storage. The SDK always writes to local disk first, and the mirror copy follows. If mirroring fails, the SDK emits `mirror_error` and the agent carries on uninterrupted. A Postgres outage therefore shows up as `mirror_error` while the run continues. The Claude Cookbook's Python hosting example recommends `SessionStore` for multi-host production, and a `/data` volume is fine for a single host or Modal.